**Q: What contract does my class have to satisfy to act as the transport for the Anthropic Java SDK?**

It has to implement the SDK's `HttpClient` interface. That is the middle step of three for a completely custom HTTP client:

1. In your build, put `anthropic-java-core` where `anthropic-java` was. The core artifact has no OkHttp dependency.
2. Write your class so that it implements `HttpClient`.
3. Construct `AnthropicClientImpl` using your class, or `AnthropicClientAsyncImpl` if you want the asynchronous client.

You won't use `AnthropicOkHttpClient` on this route, because that class belongs to `anthropic-java-client-okhttp`, the artifact that depends on OkHttp. The implementation classes in `anthropic-java-core` can work with any HTTP client.